The host of an Inference hooks endpoint, the URL where Anthropic requests verdicts from a Claude Enterprise organization's server, must have an IPv4 address. When the host has IPv6 addresses as well, Anthropic still uses the IPv4 one. Two kinds of URL are refused outright: one whose host is `localhost`, and one whose host is an IPv6 address.